Claude for Excel and Claude for PowerPoint, Anthropic's add-ins for the two Microsoft applications, let Claude pass context across multiple Excel and PowerPoint files within one continuous conversation. Anthropic lists what this includes: reading cell values, writing formulas, merging data sets, editing slides, and carrying the user's conversation across the files that are open.